A podcast studio's show-notes writer keeps two sampling settings in a shared config file: `top_p` at 0.9 and a `temperature` value. Its OpenAI SDK wrapper attaches both to each call, and the first test on `claude-opus-4-7` ends in a 400 error.

Two rules of the OpenAI SDK compatibility layer, which lets OpenAI clients reach the Claude API, are involved. First, `top_p` is handed on to the model, and Claude 4.7 and later models and Claude Mythos Preview reject every value except the default, `0.99`. Second, a request containing both `temperature` and `top_p` returns a 400 error as well.

For Claude Opus 4.7 the wrapper should omit both fields, since these models also reject a `temperature` below 1. When testing an earlier model such as Claude Sonnet 4.6, it should send one of the two at most.